Minutes before a client demo, a web designer named Jonas needs Claude Code to help with a few last fixes, and he wants fast mode for just this sitting. His habit has been to switch it on and leave a sticky note on his monitor reminding him to switch it off tomorrow.

Claude Code 2.1.359 (January 5, 2027) added a key that makes the note unnecessary. In the `/fast` dialog, pressing `s` turns fast mode on or off for the current session only. Jonas types `/fast`, presses `s`, and the change applies to the session he is in and to no other. The key works in both directions, so someone who normally keeps fast mode on can press `s` in the same dialog to turn it off for a single session.